`PushNotification` is the Claude Code tool that sends you notifications. From a local session it sends a desktop notification. With Remote Control or in a cloud session, it sends a push to your phone. By default, the tool isn't available in local sessions on Amazon Bedrock, Claude Platform on AWS, Google Cloud's Agent Platform, or Microsoft Foundry.